**Q: Our team is moving to Claude in Microsoft Foundry. Will my existing Ruby code built on `Anthropic::Client` carry over, including our batch jobs?**

Most of it will, but the batch jobs will not. The Anthropic Ruby SDK provides `Anthropic::FoundryClient` for talking to Claude in Microsoft Foundry, and it has the same interface as `Anthropic::Client`. A call such as `anthropic.messages.create` has the same shape on either client.

There are two exceptions: the Models API and the Message Batches API. Foundry does not serve them, so they fall outside what `Anthropic::FoundryClient` offers. Before you switch, search your code for anything that relies on either API, since those parts cannot run against Foundry.